The `claude-api` skill, an open-source Agent Skill bundled with Claude Code, handles both plain requests and subcommands. A plain request for a chat application looks like this:

```text
Build a streaming chat UI with the Claude API in TypeScript
```

A migration uses the `migrate` subcommand:

```text
/claude-api migrate this code base to the latest Claude Opus model and re-tune effort
```

For either task, the skill loads the relevant language-specific documentation and guides Claude through the implementation with current API patterns and best practices.